Blank output from curl, or a complaint about the HTTP/2 protocol, is the symptom of one specific mistake in scripts that borrow a login from Anthropic's `ant` CLI to call the Claude API. Look at the command that fills the bearer value. If it reads `ant auth print-credentials` with nothing after it, the header received the entire set of credentials as JSON. The fix is one flag, used every time an `Authorization` header is assembled:

```sh
ant auth print-credentials --access-token
```